**Post-incident review: an overnight session that cost more than planned**

**What happened.** A research agent on Claude Managed Agents (beta) ran a session overnight and spent more than the team expected. Nobody saw it until morning.

**Finding 1: no cap.** The engineer had looked for a spending limit among the environment's settings. The `budget` field belongs to sessions and deployments, and neither had one. Both now carry a cap that matches the expected cost of a run. The amount is written in cents: "500" is $5.

**Finding 2: no signal.** No webhooks fed the team's alerting. Alerts now fire when a session reaches its budget, goes idle, or terminates, and the on-call engineer checks the cause whenever one goes idle.

**Finding 3: an unclear picture of where settings live.** The team recorded which object holds each security field:

- Environment: `networking.type`
- Each environment variable credential in a vault: `injection_location` and `networking`
- Each web tool: `allowed_domains`
- Each tool: `permission_policy`
- Agent toolset: `default_config.enabled`
- Each session and deployment: `budget`

**Follow-up.** To look for other gaps, the team updated Claude Code, set up the `ant` CLI for the agent's workspace, and ran the check that ships in the Claude API skill:

```text
/claude-api managed-agents-secure
```

The command compares an agent, its environments, and its vaults with Anthropic's secure deployment guide. It is read-only. Its report names each setting to change, gives the recommended value, and lists questions that only the team can answer.